**Q: What output limit makes sense for Claude Opus 4.7 at `xhigh` or `max`?**

A large one. Start `max_tokens` at 64k tokens and tune from there. `xhigh` and `max` are the two highest values of the effort parameter, which controls how many tokens Claude spends. At those levels Claude Opus 4.7 needs room to think and to act across subagents and tool calls.

Treat 64k as a reasonable default to adjust, not as a required value. The two settings are separate fields on a Messages API request: the level goes in `output_config.effort` and the limit goes in `max_tokens`. Whenever you raise effort to `xhigh` or `max` on this model, check that a small limit from an earlier configuration isn't still in place.